A developer building a search index of staff conversations for a marketing agency detects removals by waiting for a 404. Conversations that employees removed weeks ago still linger in the index as empty entries, while their attachments fail to download.

Anthropic's Compliance API does not return 404 for a chat that a user deleted in claude.ai. The chat stays listed and readable, with its `deleted_at` field populated, but its message content is no longer there. The files attached to the chat, the files generated by tools in it, and its artifacts are usually deleted along with it, which explains the failed downloads.

The indexer should test `deleted_at` on each chat to spot user deletions. A chat 404 points to other causes: a hard delete through the Compliance API, retention-policy removal, or an organization the key cannot read.